Research into the ways AI tools such as Claude were changing creative and business processes led Joseph Feller (University College Cork) and Rick Dakan (Ringling College of Art and Design) to define four competencies for human-AI collaboration. The two professors did this work in 2023-2024, and the result is the AI Fluency Framework. A partnership between them and Anthropic turned the framework into a Claude Academy course, "AI Fluency: Framework and foundations."